A bioinformatician's sequencing runs sit on her university's computing cluster and are far too large to copy onto her laptop. She wants an AI agent to work on them while she sits in the library with only that laptop.

Claude Science, Anthropic's research app, is installed wherever the data lives. That can be a laptop, a lab Linux box, an HPC (high-performance computing) login node, or a cloud VM. Data, compute environments, and agents stay on that machine. The application runs as a daemon, a background program whose interface appears in a browser, and when the daemon runs remotely the scientist connects from a laptop browser over an SSH tunnel. In her case, she installs Claude Science on the HPC login node, opens an SSH tunnel from the laptop, and works in her browser.